An architecture studio's tool has a lead agent and several helpers checking drawings against a project brief. When the client cancels the project, the developer wants everything halted, and had begun writing a loop that stops each helper in turn.

In a Claude Managed Agents (beta) multiagent session, one event covers it. A `user.interrupt` sent without `session_thread_id` interrupts every non-archived thread in the session, the primary (coordinator) thread included. With the Python SDK:

```python
client.beta.sessions.events.send(
    session.id,
    events=[{"type": "user.interrupt"}],
)
```

The same breadth makes it the wrong event for pausing the coordinator alone, since it is not a primary-only stop; targeting one thread requires passing `session_thread_id`. If the agent has dynamic workflows turned on, open workflow runs and their threads are governed by their own interrupt rules.